Promptfoo results in `data/results.csv` are stored as text, with a bracketed PASS or FAIL followed by a decimal score in parentheses, and they must be split apart before pass rates or score statistics can be computed. Anthropic's Claude Cookbook summarization guide of August 7, 2024 does the splitting with a regular expression in Python, and cells with no match are recorded as `"UNKNOWN"` with a score of `0.0`. The function responsible is `extract_result`:

```python
def extract_result(text):
    match = re.search(r"\[(PASS|FAIL)\]\s*\((\d+\.\d+)\)", str(text))
    if match:
        return match.group(1), float(match.group(2))
    return "UNKNOWN", 0.0

for col in df.columns[2:]:
    df[f"{col}_result"], df[f"{col}_score"] = zip(*df[col].apply(extract_result), strict=False)
```